**One layout for hours from different sources**

Payroll hours for a small business can arrive from Gusto, from QuickBooks Payroll or from an uploaded spreadsheet. Claude is instructed to produce a single shape from them: each person gets one row for each day, under these ten columns.

```
person | date | in | out | break_min | regular | ot | pto | holiday | job
```

This normalizing step comes from payroll-prep, a skill in the Small Business plugin that Anthropic keeps in the anthropics/knowledge-work-plugins repository on GitHub.